Claude for Manufacturing, a plugin in Anthropic's claude-plugins-official repository, lists "Nothing is applied without a yes" among its safety rules. When one of its skills finds a correction to make in a plant's data, it proposes the correction, shows it to the user, and applies it only after approval. The plugin's README treats coding a fix and applying that fix as two separate decisions.